**`is_error` cannot accompany `status` in a Claude tool result**

`is_error` is not allowed on a `tool_result` block that also has `status`, the field that async tools on the Messages API use to mark a call as `"running"` or `"failed"`. Some SDK helpers set `is_error` automatically; `error_result()` in the Rust SDK is one. When a helper does that, construct the block by hand and leave `is_error` out, as in this Python dictionary:

```python
{"type": "tool_result", "tool_use_id": tool_use_id,
 "content": "Missing input: package", "status": "failed"}
```